For processing and analyzing documents, the Claude marketplace lists a plugin that offers both remote API support and local conversion support. That plugin is Docling MCP, an MCP server credited to the Docling team. Its page, found at claude.com/marketplace/plugins/docling-mcp, carries an "Add to Claude" link and names the Docling team under "Made by".